**Q: Can a session in a Claude Managed Agents self-hosted sandbox on Kubernetes run indefinitely, as long as the pod stays healthy?**

No, pod health is not the only limit. In the Kubernetes recipe for Claude Managed Agents self-hosted sandboxes, which runs one gVisor pod per session, the session token handed to a sandbox has a limited life. If the sandbox is still running its session at the moment that token expires, the server drops the sandbox. This is a known gap of the recipe, so allow for it with long-running sessions. After the drop, the next message sent to the session queues new work.